"One concrete first task" is a pre-send item in the Claude Code communications kit. It asks whoever writes the launch announcement to choose a real bug or a real file from the company's own codebase and name it as the thing to try in Claude Code. The kit's example is "fix the flaky test in `auth_test.go`". A specific task of that kind converts readers, while generic examples don't.